`/commercial-legal:escalation-flagger` is the command that runs the escalation-flagger skill from Anthropic's commercial-legal plugin (repository anthropics/claude-for-legal). Its argument either describes the issue or references a review memo. The skill is meant for requests like "who needs to approve this", "escalate this", "does this need GC sign-off" or "route this for approval", and for cases where another skill finds an issue beyond the reviewer's authority. An example with a described issue:

```
/commercial-legal:escalation-flagger
The Acme MSA has uncapped liability — who approves and what do I say?
```